The Claude Agent SDK, available for Python and TypeScript, shares its foundation with Claude Code. Because of that common base, an agent built with the SDK has access to Claude Code's filesystem-based features. These include project instructions, meaning `CLAUDE.md` files and rules, along with skills, hooks, and more. Which of the user, project, and local settings get loaded is governed by the setting sources option, named `setting_sources` in Python and `settingSources` in TypeScript.